**Reading a request log: which Skills API operation was that?**

A developer on Claude Platform inherits a deployment script and turns on request logging to learn what it does. The log records only the HTTP method and the path. Four Skills API lines appear, with the version number shown here as `<version>`:

```
1  GET    /v1/skills
2  POST   /v1/skills
3  POST   /v1/skills/skill_abc123/versions
4  DELETE /v1/skills/skill_abc123/versions/<version>
```

**Lines 1 and 2** share the bare path `/v1/skills`. Just two of the API's eight operations have a path without parameters, and these are the two: the `GET` is List Skills and the `POST` is Create Skill. Every one of the remaining six operations carries the skill's `{id}`, so a log line with no skill ID can only be one of this pair.

**Line 3** uses the same method as line 2 but does a different job. The Skills API has two `POST` operations. Create Skill has no ID in its path. Create Version, at `/v1/skills/{id}/versions`, names an existing skill in its path. Line 3 is therefore Create Version, adding a version to `skill_abc123`.

**Line 4** is Delete Version, `DELETE /v1/skills/{id}/versions/{version}`. The path holds two values, the skill ID and the version, and the call removes that one version of `skill_abc123`.

Put together, the script lists the skills, creates a skill, creates a version under `skill_abc123`, and removes one version of `skill_abc123`. The quickest test for the two `POST` lines was whether a skill ID followed `/v1/skills`, and the quickest test for the `DELETE` line was whether the path went on to `/versions/` and a version.